**`BetaManagedAgentsMultiagentAdvisor`**

`BetaManagedAgentsMultiagentAdvisor` is the multiagent advisor setting in the beta Claude Managed Agents API. It controls whether the session's primary thread can consult an advisor model. The type is a union of an enabled variant and a disabled variant. For parameters, the matching type is `BetaManagedAgentsMultiagentAdvisorParams`, which describes the same choice.

```
BetaManagedAgentsMultiagentAdvisor =
  BetaManagedAgentsMultiagentAdvisorEnabled
  or BetaManagedAgentsMultiagentAdvisorDisabled
```